All that a weekend support agent has is a ticket number left by a colleague, with a note saying the fix should be written up for customers. He wasn't on the thread and doesn't know whether the help center already covers it.

When given a ticket reference, the `/kb-article` skill in Anthropic's customer-support plugin tells Claude to look up the full context in three connected tools. From the support platform, Claude pulls the ticket thread, the resolution, and any internal notes. In the knowledge base, it checks whether a similar article already exists, which decides between updating that article and creating a new one. In the project tracker, it checks for a related bug or feature request. The agent triggers these lookups by including the ticket in the command, following the skill's example:

```
/kb-article Ticket #4521 — customer couldn't export data over 10k rows
```